**Where to begin when responses must arrive sooner**

A team wants to cut waiting time in its Claude API app and has many candidates: a different model, another effort level, altered thinking settings, reworded prompts. Model, effort and thinking get measured jointly, and other changes are tried in combination on the strongest of those setups. That stage is the latency search. Prompt wording is refined afterwards, one change per round, with model and effort already fixed. That later stage uses the eval hill-climb loop, which also provides the saved state.